A program manager at a freight company has approval to build an AI agent for shipment exceptions, and she is drawing up the schedule. She has placed system logins and the security review near the end, after the engineering is done.

Anthropic's forward deployed engineering (FDE) team would reverse that order. In "How Anthropic's engineers turn ideas into AI agents," a Notes from the Field article by Abby Sticha dated December 7, 2026, the team says that in its experience most of a build's schedule risk sits in the readiness checklist. That checklist covers systems and environments, process knowledge, data access, people, and security and compliance.

The team suggests starting access requests, environment provisioning, and security and architecture reviews on day one. These items often depend on other teams, and they can take longer than the build itself.